Support lead Sofia is adding a free-text search box to an internal tool backed by HubSpot and wants to tell her team which fields a typed word is checked against.

The box feeds the `query` field of HubSpot CRM search (`POST /crm/v3/objects/{type}/search`). The hubspot-api reference in Anthropic's claude-tag-plugins repository lists the default searchable properties for each object type:

- **contacts**: `firstname`, `lastname`, `email`, `phone`, `hs_additional_emails`, `fax`, `mobilephone`, `company`, `hs_marketable_until_renewal`
- **companies**: `name`, `domain`, `website`, `phone`
- **deals**: `dealname`, `pipeline`, `dealstage`, `description`, `dealtype`
- **tickets**: `subject`, `content`, `hs_pipeline_stage`, `hs_ticket_category`, `hs_ticket_id`

```
POST /crm/v3/objects/tickets/search
{"query": "refund"}
```

For Sofia's team, that request looks at a ticket's subject, content, pipeline stage, category and ID.